Treble damages under §284 are noted next to willfulness in the list of issues that Claude is told to flag, and not opine on, when charting patent infringement for attorney review. The case cited for willfulness is a 2016 decision, *Halo Elecs., Inc. v. Pulse Elecs., Inc.*, reported at 579 U.S. 93. Both references sit in `/claim-chart`, a skill of the litigation-legal plugin in the claude-for-legal repository that Anthropic publishes on GitHub.